Every few weeks, the manager of an online tea store picks out the same kinds of people by hand: repeat buyers, contacts tagged as wholesale, readers who clicked the last promotion. She would like to define these groups once in Poptin and use them again.

A segment is such a group of contacts, and the `build-poptin-email-segment` skill creates or updates reusable ones. It belongs to Email Campaigns - Automations.app, a Claude marketplace plugin with 14 skills for Poptin email campaigns. The skill builds segments from four kinds of input: verified contact properties, tags, purchase behavior, or campaign engagement.

Her repeat buyers fall under purchase behavior, her wholesale contacts under tags, and her recent clickers under campaign engagement. Since the skill also updates segments, she can revise an existing group when her criteria change. The plugin is instruction-only, and Poptin is connected separately.